A junior developer's data import tool quits at the first failed request, and he spends mornings restarting it. Hearing colleagues praise AI systems that work through tasks alone, he asks what actually gives them their advantage.

Anthropic's guide "Building Effective AI Agents" attributes the power of AI agents, language model systems that direct their own processes, to a combination of capacities. One part is autonomous reasoning and tool selection: the agent thinks through the task and picks which tools to use. The other part is the ability to recover from errors and maintain persistence toward goal completion. The guide's point is that these come together, so choosing well is paired with continuing after something goes wrong. The developer's import tool lacks the second part, since it neither recovers from a failure nor keeps working toward the goal.